Running out of capacity on a growing research project does not have to end the work for a group on Anthropic's Claude Team plan for scientists. Extra usage credits exist for this case, though they are something the group applies for rather than a feature that comes with a seat. The channel for that application is Anthropic's AI for Science program.